When someone attaches a file in a Claude chat or project, an organization's existing data security tools can allow or deny it by looking at its Microsoft Purview sensitivity label or its content. Chats in the unified Claude experience are included, although some files and some Claude surfaces aren't covered. The capability is called file checks and was in beta as of December 9, 2026. It runs on inference hooks, which link Claude to those security tools.